**Q: Our team wants a general code review command for Claude Code. What does the `/review` example in plugin-dev ask Claude to look at?**

The `/review` example in the plugin-dev plugin's command-development skill (anthropics/claude-plugins-official) is saved as `.claude/commands/review.md` with `allowed-tools: Read, Bash(git:*)`. It tells Claude to review the repository's code in three areas. Code quality covers readability and maintainability, consistent style and formatting, and appropriate abstraction levels. Potential issues are logic errors or bugs, edge cases not handled, and performance concerns. Best practices means checking that design patterns are used correctly, error handling is present and documentation is adequate.

The last line of the command reads "Provide specific feedback with file and line references." It is invoked as `/review`, with no arguments.